Suppose a Java program holds a question as an ordinary string and wants Claude's reply as a `Message` object. With the Anthropic Java SDK, the reply comes from `client.messages().create(params)`, and `params` comes from a builder that names the model (`claude-opus-5-6`, through its constant), sets max tokens to 1000 and ends with `.build()`. The step that makes the string into a user turn is the builder method `.addUserMessage`.

```java
var client = AnthropicOkHttpClient.fromEnv();
var params = MessageCreateParams.builder()
    .model(Model.CLAUDE_OPUS_5_6)
    .maxTokens(1000)
    .addUserMessage("Explain offshore wind in two sentences.")
    .build();
Message message = client.messages().create(params);
```